A business intelligence analyst wants one detailed table that slices Claude spending seven ways at once, then pivots it in her own tool.

The Claude API's beta Get Cost By Dimension endpoint does the slicing through `group_by[]`, which accepts at most 5 dimensions, not counting `cost_type` and `token_type`. Dimensions include `actor`, `actor_type`, `agent_id`, `api_key_id`, `claude_project_id`, `claude_tag_category`, `claude_tag_user_id`, `context_window`, `cost_type`, `deployment_id`, `environment_id`, `inference_geo`, `model`, `organization_id`, `product`, `rbac_group_id`, `service_tier`, `session_id`, `slack_channel_id`, `speed` and `token_type`.

Seven dimensions fit only when two of them are the uncounted ones:

```
GET /v1/organizations/analytics/cost?starting_at=2026-04-01T00:00:00Z&group_by[]=model&group_by[]=product&group_by[]=speed&group_by[]=service_tier&group_by[]=inference_geo&group_by[]=cost_type&group_by[]=token_type
```

A sixth counted dimension, such as `actor`, would need a separate request or would have to replace one of the five.